**Where does Claude Code keep the prompts I get back with the up arrow?**

*And does that list get cleared along with old transcripts after 30 days?*

They're in `~/.claude/history.jsonl`, which records the prompts you've typed along with a timestamp and project path. Claude Code uses the file for up-arrow recall, `Ctrl+R` history search, and `!` shell-command completion.

Normally it isn't cleared with old transcripts. The retention sweep, the cleanup that deletes session data older than `cleanupPeriodDays` (30 days by default), leaves `history.jsonl` alone, and Claude Code keeps it until you delete it. There's one exception: when the HIPAA configuration applies to your sessions, each sweep removes the entries that are older than `cleanupPeriodDays`.